The Learning Output Style plugin for Claude Code provides educational insights while a coding session is under way. These insights are brief explanations that cover codebase patterns, design decisions and implementation approaches. They are formatted in distinct insight blocks, and they come in addition to the plugin's requests for code written by the user.